**The SDK method is `threads.events.stream`, so the URL for streaming a thread must end in `/threads/{thread_id}/events/stream`, right?**

No, the thread URL has no `events` segment before `stream`. In Claude Managed Agents (beta), a session thread is one subagent's event stream in a multiagent session, and its streaming path differs in shape from the session-level one:

```
Whole session: GET /v1/sessions/{session_id}/events/stream
One thread:    GET /v1/sessions/{session_id}/threads/{thread_id}/stream
```

The mix-up is easy to make, because the Python and TypeScript method, `client.beta.sessions.threads.events.stream`, does include `events` in its name. If you write the HTTP request by hand, end the path with `/threads/{thread_id}/stream` and send the header `anthropic-beta: managed-agents-2026-04-01`. The operation is named StreamThreadEvents and uses server-sent events.